Anthropic's courses and tutorials for nonprofits are training material offered free of charge. They require no technical background, and Anthropic's stated aim for them is to help nonprofit teams feel confident using AI. Free training is one of the parts of Claude for Nonprofits, together with nonprofit pricing, skills and plugins, and a network of partners.